**Two Ways to Connect Claude Desktop to Microsoft 365**

Claude Desktop on AWS, Google Cloud, and Microsoft Foundry can reach an organization's Microsoft 365 (M365) content through a connector, a component that links Claude to outside data. Anthropic's announcement of June 22, 2026 describes a Microsoft 365 connector and a local connector.

| | Microsoft 365 connector | Local connector |
|---|---|---|
| What Anthropic says of it | It gives Claude access to mail and documents through the customer's own Entra app. | The connection stays between the device and Microsoft. |
| Other details | It has tenant allowlisting and supports GCC High/DoD endpoints in beta. | Anthropic recommends it for the strictest residency requirements. |

An M365 connector that can run entirely on the device is one of four features that Anthropic names for deploying Claude Desktop organization-wide. The other three are per-user SSO (single sign-on), MDM (mobile device management) policy templates, and an offline installer option. Anthropic pairs these with the ability of IT teams to keep inference, the running of the model, inside their own environment across products.

The connectors sit within a wider set of customer controls. The customer decides which endpoints data connectors reach, and also controls the aggregated telemetry that Anthropic receives. Inference takes place on the customer's cloud, in the regions that the customer configures, while conversation history is stored locally.